**What does the consumer intake template ask about?**

In the Claude for Law School Clinics plugin, the `consumer.md` template for the `/client-intake` skill covers five areas: the type of debt, who is contacting the client, documentation, whether anything has been filed against the client, and timeline. It is one of four practice-area intake templates listed for the skill, alongside `immigration.md`, `housing.md` and `family.md`, and all four include timeline as a topic. The file belongs in `legal-clinic/skills/client-intake/references/intake-templates/` in Anthropic's claude-for-legal GitHub repository.